Getting the Claude API to summarize older turns automatically takes three choices in the TypeScript SDK: the beta namespace, a beta flag and a context edit. Note the spellings, since the edit type uses an underscore (`compact_20260112`) and the flag uses hyphens (`compact-2026-01-12`). Together they turn on compaction, a beta for Fable / Mythos 5/5.1/5.2, Opus 4.6+ and Sonnet 4.6+.

```typescript
const response = await client.beta.messages.create({
  model: "claude-opus-5-6",
  max_tokens: 16000,
  messages: [{ role: "user", content: "Help me build a Python web scraper" }],
  context_management: { edits: [{ type: "compact_20260112" }] },
  betas: ["compact-2026-01-12"],
});
```